**How the marketplace zip is uploaded for validation**

To have a zipped plugin marketplace checked by the Claude API, a client sends a `multipart/form-data` request containing the `.zip` as a file part with a filename. With curl, that part is written as follows, together with the header `Content-Type: multipart/form-data`:

```bash
-F 'archive=@/path/to/archive'
```

The field's name is `archive`, and it is the only form field Validate Plugin Marketplace Archive accepts, since any other produces a 400. The zip must be DEFLATE- or STORE-compressed and no larger than 32 MB. Access requires a Claude Enterprise organization; Claude Console organizations and those with HIPAA readiness enabled are excluded.